# Decision Guide: Which ZoomInfo Capability Fits the Sales Task in Claude?

The ZoomInfo connector in the Claude marketplace covers several sales tasks. This guide matches each situation to what ZoomInfo's listing describes.

**You have no list yet.** The listing says the connector supports lead generation and builds targeted prospect and account lists.

**You have names but few details.** Use enrichment. According to ZoomInfo, contacts and companies can be filled out with 300+ data points, among them org structure, technographics, firmographics, direct dials and verified work emails.

**You know your best customers and want more like them.** The connector finds lookalikes of those customers.

**You need to decide whom to contact.** The connector gives contact recommendations ranked by machine learning, which the listing calls "ML-ranked." They are tuned to one of three motions: prospecting, deal acceleration or renewal.

**You need depth on one deal or account.** Choose account and contact research. It merges ZoomInfo's market data with your own CRM (customer relationship management) records and conversation history, and it is built for deal reviews, meeting prep, stakeholder mapping and relationship intelligence.

**You want to keep a result for later action.** Any result set can be saved as an audience in ZoomInfo for activation. The connector's tools for audiences, engagements and go-to-market (GTM) context are `browse_audiences`, `get_audience`, `browse_engagements`, `get_gtm_context` and `update_gtm_context`.